**Q: What's inside the ServiceNow SDK plugin for Claude, and when is it supposed to kick in?**

The Claude marketplace listing for the ServiceNow SDK plugin shows a skill named now-sdk under "What's included". The skill's description says when it should be used. One trigger is what the user talks about: it applies whenever the user mentions fluent, ServiceNow, or the now-sdk. Another trigger is where the work happens: it applies when the user prompts for edits within a fluent application, which the description identifies by a `now.config.json` file at the project root. These two conditions are joined by "OR", so either one is enough for the skill to apply.